Binary rules in NVIDIA OpenShell extending to child processes is behavior that one reference project explicitly does not count as a defect. The same project leaves sandbox JWT expiry open in a different way: it had not yet re-checked that item on OpenShell 0.1.2. Neither item has an issue number. Both appear at the foot of the issue table in `ISSUES.md` for openshell-policy, the directory in anthropics/claude-quickstarts that holds Claude Managed Agents sandboxes to a signed limit on network access.